**Q: Which callback URL do I register for Claude Desktop, and is it different for mobile?**

It's the same one. All of the hosted Claude apps send a single fixed OAuth redirect URI when a user connects to your remote MCP server. That group is claude.ai on the web, Claude Desktop, Claude mobile, and Cowork. Register exactly this value with your authorization server:

```text
https://claude.ai/api/mcp/auth_callback
```

One entry covers all four apps, so there's no separate Desktop, mobile, or Cowork URL to add. Claude Code is the exception: it doesn't use this callback. It uses a loopback redirect on a port that varies per session, and your authorization server must accept that as well.